**My error mapper turns every Files API 400 into "bad file". Too coarse?**

*I'm building a wrapper around the Claude Files API and want messages that actually help our support team.*

Yes, because status 400 covers five common failures with different fixes:

- The file's type doesn't match the content block type, such as an image file in a `document` block.
- The request tries to download a file that was uploaded, which isn't allowed.
- The file is larger than the context window.
- The file name is invalid.
- The organization has reached its 1 TB storage limit.

Two other failures have their own codes. A `file_id` that doesn't exist, or that you don't have access to, returns 404. A file above 500 MB returns 413.